An in-house commercial team may want a redline memo showing how a vendor's master services agreement (MSA) compares with its playbook, or it may want incoming NDAs rated GREEN, YELLOW or RED so that lawyers see only the difficult ones. Anthropic's Claude for Legal repository gives the first job to the Vendor Agreement Reviewer and the second to the NDA Triager. Both agents belong to the `commercial-legal` plugin and share one slash command, `/commercial-legal:review`. A lawyer still reviews and verifies the memo or the rating before anyone relies on it.